**Hiding the always-allow choice in a TypeScript Agent SDK prompt**

A custom permission prompt might include a choice that allows a tool permanently. For certain requests that persistent choice should be left out. An app on Agent SDK v0.3.268 or later can tell which ones from a boolean that the TypeScript Agent SDK passes to its `canUseTool` callback, named `suppressAlwaysAllowRule`. Omit the choice whenever the flag is `true`; `showAlwaysAllow` here is the app's own variable:

```typescript
const showAlwaysAllow = options.suppressAlwaysAllowRule !== true;
```